**Identity attributes in Claude Agent SDK telemetry**

Identity attributes are values that the Claude Code CLI adds to every OpenTelemetry event it exports. The Claude Agent SDK runs that CLI as a child process, so SDK agents emit them too. The CLI bases the attributes on the credential it uses to call Anthropic. In an application where one deployment serves many end users, they describe the service's credential. They do not reveal which end user the agent was acting for. That information has to be injected separately as resource attributes on each `query()` call.